Two working agents, a code reviewer and a test writer, already support the backend of a ferry-timetable app. The developer now needs the Python code for a third agent that can pass jobs to both.

In Claude Managed Agents, a beta feature (header `managed-agents-2026-04-01`), one create call in the Python SDK defines that lead and lists its subagents, the agents it may delegate to:

```python
lead_agent = client.beta.agents.create(
    name="Engineering Lead",
    model="claude-opus-5-6",
    system="You coordinate engineering work. Delegate code review to the reviewer agent and test writing to the test agent.",
    tools=[
        {"type": "agent_toolset_20260401"},
    ],
    multiagent={
        "type": "multiagent_20261001",
        "subagents": {
            "type": "enabled",
            "predefined_agents": [
                {"type": "agent", "id": reviewer_agent.id},
                {"type": "agent", "id": test_writer_agent.id},
            ],
        },
    },
)
```

Order matters: `reviewer_agent` and `test_writer_agent` must be created before this call, because the entries reference their IDs. Delegation goes one level deep, so listing an agent that itself has `multiagent` set fails with a 400 validation error. The `multiagent_20261001` type is unavailable on Amazon Bedrock.